**The `match` object of a federation rule**

`match` is a nested object on each federation rule in the example response of List Federation Rules, the beta Claude API endpoint at `GET /v1/organizations/federation_rules`. It contains four fields: `audience`, `claims`, `condition` and `subject_prefix`. Of these, `claims` is an object of string values. With placeholder values it looks like this:

```json
"match": {
  "audience": "audience",
  "claims": {
    "foo": "string"
  },
  "condition": "condition",
  "subject_prefix": "subject_prefix"
}
```